**Weird one today: the Claude Approvals check on a contributor's PR says "Cannot tell who wrote this change". Where do I even start?**

Start with the check's summary. Open the **Claude Approvals** check from the list of checks at the bottom of the pull request's **Conversation** tab, and follow the steps that the summary lists.

This title can come up when a rule in the policy file uses `"!pr/authors"`, which creates a seat that excludes the change's authors, for example on a pull request from a fork or an outside contributor. Normally a maintainer, meaning someone with write access, who isn't a known author can approve to fill that seat. When the title reads **Cannot tell who wrote this change**, the summary's steps are what to follow.